Supermetrics Marketing Analytics, a Claude marketplace plugin for ad campaign and social media analytics, lists `data_query` and `get_async_query_results` among its tools for Claude. It also lists three discovery tools, `data_source_discovery`, `accounts_discovery` and `field_discovery`, and one tool named for a single platform, `instagram_insights`. These six are part of a longer tool list on the plugin's marketplace page.